**Letting a cheaper Claude model ask a stronger one for a plan**

A developer may want a fast, inexpensive Claude model to handle a task but still get strategic input from a more intelligent model partway through. On the Claude API, the feature for this is the advisor tool, available in beta. The working model is called the executor, and the model it consults mid-generation is called the advisor. The advisor's contribution is a plan or a course correction based on its reading of the conversation. Completing the task remains the executor's job.